**Can pruning delete the CA that my MCP tunnel depends on?**

*We prune in Argo CD. Own CA, Claude Enterprise MCP tunnel stack. Any risk?*

There is a risk if the Kubernetes Secret that holds your CA (certificate authority) is one of the manifests in the tunnel stack's Argo CD Application. In that position, a prune could remove it, and so could a cascading delete. Keep your own CA's Secret out of the Application's manifests altogether.

Note that two Secrets are involved. The advice concerns the Secret for the CA that you supply. It is separate from the Secret in which the stack's setup component stores the certificates, which has the same name as the Application.